**`start`, `end`, `title`, `attendees` in Ring 1's expected tool call**

The `input` printed by Ring 1, the single-call Python program in Anthropic's Claude API tutorial "Build a tool-using agent", holds four fields. Given a request for a 30-minute sync with alice@example.com and bob@example.com on Monday, March 30, 2026 at 10am, the expected output from `claude-opus-5-6` sets `start` to 10:00 and `end` to 10:30 on that date, chooses the title `'Sync'` and lists both addresses.

```text
Input: {'title': 'Sync', 'start': '2026-03-30T10:00:00', 'end': '2026-03-30T10:30:00', 'attendees': ['alice@example.com', 'bob@example.com']}
```